# Naming workshop results: nine candidates judged against the Claude Managed Agents branding rules

A partner is integrating Claude Managed Agents (beta) into a developer tool whose agent is already known as Patchwork. The team wants to reference Claude, so Anthropic's branding guidelines apply. Each idea from the workshop received a verdict.

| Candidate | Verdict | Reason |
| --- | --- | --- |
| "Patchwork Powered by Claude" | Allowed | It fills in "{YourAgentName} Powered by Claude", the pattern for an existing agent name. |
| "Claude Agent" in a dropdown | Allowed | This is the preferred dropdown wording. |
| "Claude" in a menu labeled "Agents" | Allowed | The menu's label meets the condition for the short form. |
| "Claude" in a menu labeled "Tools" | Change it | The short form is allowed within a menu already labeled "Agents". |
| "Claude Code" | Not allowed | The name is prohibited. |
| "Claude Code Agent" | Not allowed | The longer variant is prohibited as well. |
| "Claude Cowork" | Not allowed | The name is prohibited. |
| "Claude Cowork Agent" | Not allowed | The longer variant is prohibited as well. |
| A startup banner in Claude Code-branded ASCII art | Not allowed | The ban reaches imagery in addition to words. |

The first three rows are the three approved ways to refer to Claude. The last row prompted the most discussion, because the banner would have appeared under the Patchwork name. Claude Code-branded ASCII art is ruled out regardless, along with any visual elements that mimic Claude Code.

Since the agent has a name already, the team kept it and adopted "Patchwork Powered by Claude" for the product header.